AWS's token generator libraries offer a second way to generate a short-term bearer token for Claude in Amazon Bedrock. A bearer token, or Amazon Bedrock API key, lets you call the `bedrock-mantle` endpoint without signing requests. The first way is the Amazon Bedrock console, which can generate short-term and long-term tokens alike. Instructions are under API keys in the Amazon Bedrock User Guide.